# Questions and answers: when the main Zoom MCP server lacks a tool

These answers come from the `zoom-mcp` skill in the partner-built Zoom plugin for Claude, which is published in Anthropic's knowledge-work-plugins repository.

**What does `-32602 Can not found tool` mean?**
The tool name in the request is not one that the active MCP server exposes. The skill's fix is to repeat the `tools/list` discovery call and switch to the tool names that are current for that endpoint.

**Which server handles Zoom Docs?**
Creating or fetching a Zoom Doc goes through `zoom-docs-mcp`, a dedicated server, and not through the main `zoom-mcp` server. The officially documented tools on the Zoom Docs MCP page are `create_file_with_content` and `get_file_content`.

**Can the main server create, update or delete a meeting?**
Its current tools include no deterministic ones for those operations. Meeting CRUD belongs in REST, and MCP workflows hand it off. The related skill `zoom-rest-api` covers deterministic REST API access, meeting CRUD included.

**Where is a transcript stream for a meeting in progress covered?**
The related skill `zoom-rtms` deals with live media and transcript streams during active meetings.

**What if the workflow should be driven by events?**
Event-driven recording and meeting workflows are the subject of `zoom-webhooks`.

**Which skill explains OAuth?**
Patterns for implementing OAuth are in `zoom-oauth`, which completes the list of four related skills that `zoom-mcp` names.